A user of Anthropic's Email Agent Demo might ask for newsletters to be archived automatically, for package tracking emails to be watched, or for a summary of their mail every day at 9am. Others may want an alert when a particular email arrives, or a custom email workflow of their own. All of these requests (notifications, automatic handling, pattern monitoring, scheduled actions and custom workflows) are the cases the demo's listener-creator skill is meant for.